The Claude Cookbook's speculative prompt caching demo, published May 15, 2025, compared two ways of asking a question about roughly 150k tokens of SQLite b-tree code through the Claude API; its code sets the model to `claude-sonnet-5-5`. Standard prompt caching took 20.87 seconds to the first token and 28.32 seconds in total. Warming the cache while the user typed gave 1.94 seconds and 8.40 seconds. Time to first token improved by 90.7%, and total response time by 70.4%. In the speculative run, the timer started after warming had completed.